**The `f` fix shortcut in Claude Code's `/usage`**

`f` is the fix shortcut in `/usage`, offered when the footer shows a hint like `f to fix 2 of 3`. It requires Claude Code v2.1.305 or later and works on the recommendation rows shown on Pro, Max, Ultra, Team, and Enterprise plans. Pressing it does two things in order. First, once any turn in progress has ended, Claude Code runs each `/effort` command shown in a row without `run`. Second, Claude receives one prompt containing a step for each other row it can act on, and that prompt asks Claude to show you every change before making it.